A lab technician named Devi maintains a Claude Code plugin that several research groups rely on. She wants to retire an old command and rework another, and she worries about surprising the people who use them every day.

The maintenance advice in the plugin-structure skill, from the plugin-dev plugin in Anthropic's claude-plugins-official repository, covers her case in four points. For each release she updates the version in `plugin.json`, the manifest kept in `.claude-plugin/`:

```json
{
  "name": "plugin-name",
  "version": "1.0.0"
}
```

To deprecate gracefully, she marks the old command clearly before she removes it. Any change that affects existing users gets written down as a breaking change. Finally, she tests thoroughly, checking that every component of the plugin still works after the edits. Commands, agents, skills and hooks are all components in this sense.